`files[]` is the body parameter of the Claude API's beta Create Skill Version method (`POST /v1/skills/{skill_id}/versions`). It is an array of files and holds the files to upload for the skill. The request body is form-data, declared with `Content-Type: multipart/form-data`. In a curl command, the relevant options look like this:

```bash
-H 'Content-Type: multipart/form-data' \
-F 'files[]=@/path/to/file'
```